**I use SSH remote Code sessions in Claude Desktop on 3P. My laptop has a pinned proxy and Claude Code managed settings with proxy variables. Which one does the remote session use?**

Neither. The agent (the Claude Code engine) in an SSH remote Code session takes no proxy from your device. The pinned key (`egressProxyUrl` or `egressProxyPacUrl`) doesn't reach it, the laptop's OS proxy settings don't, and proxy variables from Claude Code managed settings on the laptop don't. What applies is the remote host's own network route, together with any Claude Code managed settings on that host. If the session's traffic has to pass through a proxy, arrange that on the remote host.